Scores of 11 of 20 and then 6 of 20 came from the same configuration in one measured Claude cost search, and the first had counted as passing. Such luck is costly in a walk over model tiers and effort levels: the lucky cell becomes the incumbent, its cost c* becomes the pruning bar, and the real winner gets cut. Watching the next tier down fail offers no check on it, while the final confirmation run arrives after the pruning has happened. Of the walk's two error types, this one, the false pass, is the expensive one.